**Diagnosis: the AI security server for Inference hooks receives no traffic**

*Symptom.* People in a Claude Enterprise organization are using Claude, yet the AI security server, which should be returning allow or deny verdicts for Inference hooks, logs no verdict requests.

*Likely cause.* **Enforce verdicts** is off. That switch separates the Off state from the other two. With it off, the server is never contacted and nothing is inspected. With it on, **Mode** decides the rest: **Shadow mode** sends the server whatever you chose to check and collects verdicts while a deny blocks nothing, and **Allow the request** or **Block the request** makes a deny block the request.

*Check whether the feature was just allowed.* The **Allow for your organization** switch is in claude.ai under **Organization settings**, on the **Data and privacy** page, in the **Inference hooks** section. Switching it on unlocks the settings page and forces **Enforce verdicts** off every time. An organization that had enforcement running earlier gets no exception: inspection stays stopped until someone turns **Enforce verdicts** on again.

*Check for a badge.* If **Enforce verdicts** carries a **Requires endpoint** badge, no endpoint has been saved, and the page also warns that prompts aren't being inspected yet. Click **Configure**, type the server's `https://` address into **Endpoint URL** in the **Set up endpoint** dialog box, and click **Next**, which saves it.

*Check who is making the fix.* These changes need the `organization:manage` permission. Someone with the Admin role lacks it, so pass the job to an Owner or the Primary owner, the only roles that hold it.